**A teammate told me Claude Platform OAuth is generally available and its API is locked down. We're planning a Linked billing launch on that basis. Correct?**

No. Claude Platform OAuth is a Beta Service, and Linked billing, which lets customers pay for Claude usage through their own Claude organization, is one of its features. A Beta Service is prerelease software. You get it under your agreement with Anthropic, such as the Commercial Terms of Service, together with the Service Specific Terms. While the beta lasts, its endpoints, parameters, and behavior can all change, and it might not be suitable for production use. Plan your launch knowing that the integration you build now may need updates.